Wind-farm technicians use a dispatch agent that pulls vibration readings for a turbine, opens its repair history, and then files a work order. The developer added an extra API call after every tool result, asking Claude to "reflect before continuing," because the next step depends on what the last one returned.

Thinking on the Claude API already covers this. Thinking is Claude's reasoning through a problem before it answers, and in a tool loop it can happen between one tool call and the next. On a supported model such as `claude-sonnet-5-5`, the agent can weigh the readings before it chooses its next lookup. The developer configures it with the `thinking` field.

That reasoning is billed as output tokens. `max_tokens` is a hard limit on thinking and text together, and each request in the loop has its own, so a value that's too low cuts off the answer.